A garden-planning chat app has accumulated its own bookkeeping code: one flag for the first turn, a branch that strips the instructions from later requests, and a list mirroring every message. Bugs keep appearing in it.

All of this supports message threads, a Messages API beta in which the server holds a conversation briefly so later requests carry only new messages. The Anthropic SDK thread helper is the preferred way to use them, ahead of sending the `thread` field by hand. In Python (`anthropic` 2.2.0 or later) it comes from `client.beta.messages.thread(...)`. It adds the `message-threads-2026-08-12` header, creates the thread on the first turn, omits `system` and `tools` from continue requests, and keeps the full conversation.

That copy lives only in memory. Because gardeners return to their plans after the server process has restarted, the app still has to save the messages itself.